The Claude Tag API, in beta for Claude Enterprise organizations only, can't make some of the changes that Claude Tag read-only mode refuses in claude.ai and Slack. The limit holds whether the mode is on or off. Examples include disconnecting a Slack workspace or Enterprise Grid, attaching a Bundle to a group direct message, and making a refused setting change on the Slack defaults (Claude Tag's **Slack** page in claude.ai). To make any of them, an organization owner must turn read-only mode off first.